"A reader who verifies everything verifies nothing" is the reasoning behind tiered citation tags, which show an attorney where the real verification work lies. Under this approach a citation the user supplied stays marked `[user provided]`, one found by web search stays `[web search — verify]`, and one retrieved by a tool retains its origin as `[Westlaw]`, `[Commission / regulator site]` or the name of the MCP tool. Stripping or collapsing the tags is never allowed. The rule is written into dpa-review, the Data Processing Agreement review skill of the privacy-legal plugin in Anthropic's claude-for-legal GitHub repository.